`add_context(text_chunk, source_text)` is the basic Python function for contextual retrieval in Claude Academy's "Claude with Amazon Bedrock" course. It fills a prompt with the document text and one chunk, sends it to Claude through the example's helper functions `add_user_message` and `chat`, and returns the generated context, a newline, and then the original chunk.

```python
def add_context(text_chunk, source_text):
    prompt = f"""
    Write a short and succinct snippet of text to situate this chunk within the 
    overall source document for the purposes of improving search retrieval of the chunk.
    
    Here is the original source document:
    <document>
    {source_text}
    </document>
    
    Here is the chunk we want to situate within the whole document:
    <chunk>
    {text_chunk}
    </chunk>
    
    Answer only with the succinct context and nothing else.
    """
    
    messages = []
    add_user_message(messages, prompt)
    result = chat(messages)
    
    return result["text"] + "\n" + text_chunk
```